A running result, in async tools on the Messages API (Claude Opus 4.8 and newer models), is a `tool_result` block with `status: "running"`, and it leaves the call open. A final result is any other `tool_result` block, and it ends the call. Of these two blocks, the first is running and the second, which has no `status` field, is final:

```json
[
  { "type": "tool_result", "tool_use_id": "toolu_01", "content": "Started job 12. The tests are still running.", "status": "running" },
  { "type": "tool_result", "tool_use_id": "toolu_01", "content": "227 passed, 1 failed: test_login" }
]
```

An application sends them in separate `user` messages.